**Q: I've written YAML headers for other tools, so I assume a Claude Code slash command needs one with its name declared. Am I wrong?**

Yes, on both counts. The command-development skill in Anthropic's plugin-dev plugin describes commands as Markdown files with the `.md` extension, and the filename supplies the command name: `.claude/commands/review.md` defines `/review`, and `deploy.md` in that folder defines `/deploy`. Basic commands need no frontmatter. YAML frontmatter, a block between `---` lines at the top of the file, can be added for configuration such as `description`, `allowed-tools` and `model`:

```markdown
---
description: Review code for security issues
allowed-tools: Read, Grep, Bash(git:*)
model: sonnet
---

Review this code for security vulnerabilities...
```